A nurse coordinating a knee implant study has a participant who missed two check-ups and no longer answers the phone. She wants the study plan to say clearly what such a person is called.

The clinical-trial-protocol skill, a Claude Code skill in Anthropic's anthropics/healthcare GitHub repository, drafts preliminary trial protocols for drugs and devices. It defines this case as lost to follow-up (LTFU): a participant who fails to return for scheduled study visits and cannot be contacted despite documented attempts. Both parts of the definition matter. A missed visit alone does not qualify, because the attempts to reach the person must also have failed and been recorded.

Step 3 of the skill tells Claude to write this definition into protocol subsection 7.3, "Lost to Follow-Up", which is meant to run about 20 lines.